**Two of our admins' scripts touched the same Slack channel at once, and mine came back with `slack_channel_set_up_settings_conflict`. Can I save the channel ID it returned and patch the settings later?**

Don't rely on that ID. In the Claude Tag API (beta, Claude Enterprise organizations only), this code has status `409` and means that another change overlapped your setup request. The overlapping change might have removed or replaced the channel, so the value in `error.details.slack_channel_id` may no longer point to it.

Your request stored no setting, apart from the reply mode exception that applies after a `409`. If you still need the setup, send the setup request again.